**Q: I run a mid-tier model in Claude Managed Agents. Can it get help from a smarter model when it's stuck, without ending its turn?**

Yes, through an advisor. The July 2026 Claude Cookbook recipe "Advisor: let a working agent consult a stronger model mid-turn" adds an advisor entry to a Claude Managed Agents roster. With that entry in place, the mid-tier working model can consult a more capable model inside a turn. The consultations are observable: you can read each one off the session's event stream, and you can price it from the usage reported on the advisor thread. One case to plan for is the redacted delivery arm, the branch in which the delivery is redacted. The recipe handles it, and your code should too.